**Q: I keep seeing "DevRev" among the Claude plugins. What is it for?**

The DevRev plugin, listed in the Claude marketplace on claude.com, lets Claude interact with your DevRev workspace. Its tagline is "Search and update your company's knowledge graph." In practice that covers two jobs: searching your enterprise knowledge graph and managing customer-product relationships. The plugin works in both directions, since Claude can look information up in the workspace and can also change it. The records named in the listing are issues, tickets, enhancements and customer data, and the plugin supplies 14 tools for working with the workspace, among them `hybrid_search` and `create_issue`. The marketplace page has an "Add to Claude" link for adding it.